An application built on Claude Managed Agents (beta) has no need to create a fresh agent for each run, because agents persist after creation. Starting a session with an existing agent takes only a reference to it, and that reference is the agent ID. In the Anthropic Rust SDK, a stored `agent_id` is passed along with the ID of an environment:

```rust
let params = SessionCreateParams::builder()
    .agent(&agent_id)
    .environment_id(&environment_id)
    .build();
```